# Comparing the store ID, memory ID and `betas` on `anthropic_beta_bedrock_memory`

The `anthropic_beta_bedrock_memory` resource in the Anthropic Terraform provider describes a memory, meaning a text document at a path inside a memory store. Three of its fields respond to change in different ways.

| Field | Kind | What it holds | Behavior under change |
|---|---|---|---|
| `memory_store_id` | Required string | ID of the store to create the memory in (`memstore_...`) | Cannot be updated in place; changing it destroys and re-creates the resource |
| `id` | Read-only string | Unique ID of the memory (`mem_...`) | Stays the same when the memory's path changes |
| `betas` | Optional list of strings | Extra values for the `anthropic-beta` header | Changing only this list updates the resource in place |

Editing `memory_store_id` is the disruptive case, since Terraform replaces the resource. Editing `betas` alone is the mild one. Its values are sent in addition to `managed-agents-2026-04-01`, which is always sent, and in addition to the `betas` set on the provider. Should the API stop accepting one of the values, correct the list and run `terraform apply -refresh=false`.

The memory's `id` is never written in the resource's arguments, but retrieving, updating or deleting the memory requires it.

Both IDs meet when an existing memory is brought under Terraform's management. The import ID puts the store ID first and the memory ID second, joined by a slash:

```shell
terraform import anthropic_beta_bedrock_memory.example_beta_bedrock_memory '<memory_store_id>/<memory_id>'
```